Claude Fable 5, Fable 5.1 and Fable 5.2 do not accept the setting that asks for thinking to be off:

```json
{"thinking": {"type": "disabled"}}
```

The Claude API answers it with a 400 on each of those three versions, and the correction is to omit the `thinking` parameter entirely. Claude Opus 4.8 and Claude Opus 4.7 accept the same fragment, so a request template that was tested on either Opus model needs this field deleted before it is pointed at a Fable model.